**Worked example: adding audio to a Zoom Video SDK app on Windows**

A developer is writing a Windows client that joins a Zoom Video SDK session under the user name "Bot" and needs working audio with mute control. The "SDK Architecture Pattern" guide, shipped in the partner-built Zoom plugin in the anthropics/knowledge-work-plugins repository, says every feature uses the same 3-step pattern: get a singleton, implement the delegate (`IZoomVideoSDKDelegate`, the class whose callbacks receive events), then subscribe and use. It claims this pattern is enough to implement any feature, so the developer applies it to audio.

Getting the singleton comes first. The helpers that control the app's own streams hang directly off the SDK object, at Level 1 of its tree: `getVideoHelper()`, `getAudioHelper()`, `getShareHelper()` and `getChatHelper()` return `IZoomVideoSDKVideoHelper`, `IZoomVideoSDKAudioHelper`, `IZoomVideoSDKShareHelper` and `IZoomVideoSDKChatHelper`. Audio needs the second of these.

Next, the developer overrides `onUserAudioStatusChanged` in the delegate, since audio events arrive there.

For the third step, the join context holds `sessionName`, `userName` and a JWT `token`, and it defers audio as the guide does:

```cpp
ZoomVideoSDKSessionContext context;
context.sessionName = L"my-session";
context.userName = L"Bot";
context.token = L"your-jwt-token";
context.audioOption.connect = false;
sdk->joinSession(context);
```

Audio then starts in `onSessionJoin`, the safe place to begin media. The same callback can run `sdk->getVideoHelper()->startVideo()` and subscribe to self video with `sdk->getSessionInfo()->getMyself()->GetVideoCanvas()->subscribeWithView(selfHwnd, aspect, resolution)`. The audio calls are these:

```cpp
IZoomVideoSDKAudioHelper* audioHelper = sdk->getAudioHelper();
audioHelper->startAudio();
audioHelper->muteAudio(user);
audioHelper->unmuteAudio(user);
```